The backend of a recipe app assembles its Claude API requests in one Go function and sends them from another. The team wants to add a body field that the typed struct has no member for, and they are debating whether the building function or the sending function should add it.

Either place works with the Anthropic Go SDK, which has two ways to put an undocumented field in a JSON request body. One is calling `SetExtraFields` on the params struct, the value that holds a request's parameters. That suits the function that builds the request. The other is `option.WithJSONSet()`, a request option passed alongside the params when the call is made:

```go
message, err := client.Messages.New(context.TODO(), params,
	option.WithJSONSet("some.json.path", map[string]string{"my": "object"}),
)
```

In this call, `params` is an `anthropic.MessageNewParams` value, and the path and object are placeholders for the team's field.